**Is it a bad idea to tell Claude what I don't want in a design?**

A friend said I should only give positive instructions, but mostly I know what I hate.

**Answer:** For design work with Claude, saying what not to do is a valid technique. Claude can sometimes opt for functional choices such as standard fonts and default colors, and naming the things to avoid steers it away from them. Try phrases like "avoid generic corporate blue" or "don't use default typography." A portfolio prompt might likewise say to avoid generic layouts, AI-looking gradients or too much symmetry. You can combine these exclusions with a positive direction, such as "sophisticated and editorial," in the same prompt.